A wine-pairing app keeps two cloud buckets that Anthropic writes to, and its developer wants a push alert for each one. One bucket holds Sealed Safety Data for a workspace. The other receives only Transcripts and Safety Cases.

Organization webhooks on the Claude API (beta, header `webhooks-2026-10-07`) suit the first bucket. These buckets are customer-owned storage, called External Storage in the Admin API, and two event types report on them. `external_storage.failed` is sent when a bucket fails Anthropic's daily check. `external_storage.recovered` follows once that bucket passes a check again. She lists both in her endpoint's `enabled_events`.

The second bucket needs some other monitoring. The daily check covers buckets that a workspace uses for Sealed Safety Data, plus buckets in the `draining` status, so these events can't be relied on for a bucket that gets only Transcripts and Safety Cases.